**`anthropic::error::ErrorCode` in the Claude API Rust SDK**

`anthropic::error::ErrorCode` names specific API failures, and `EnforcedSpendLimitReached` is one of its values. An API error exposes its code through `error_code()`, and the comparison is written against `Some(&...)`, an optional reference. Use it in the Rust SDK when the code must recognize one particular failure.

```rust
use anthropic::CallError;

if let Err(CallError::Api(error)) = client.messages().create(params).await {
    if error.error_code() == Some(&anthropic::error::ErrorCode::EnforcedSpendLimitReached) {
        eprintln!("Spend limit reached: {error}");
    }
}
```